The usage dashboard for a board-game rules assistant shows double the cache-read cost that the invoice does. The assistant runs on Claude Sonnet 5.5 and reuses a long cached rulebook, and the dashboard hard-codes cache reads at 0.1x the base input price.

That multiplier is out of date for this model. On October 7, 2026, Anthropic lowered the price of prompt cache reads on Claude Sonnet 5.5 from $0.20 to $0.10 USD per million tokens, which is 0.05x the base input price instead of 0.1x. Fifty million cache-read tokens therefore cost $5 where they used to cost $10. Cache writes and all other prices were unchanged, so those lines in the dashboard stay as they are. The developer should store the cache-read rate per model, because the price of a cache read differs by model and the $0.10 figure applies to Claude Sonnet 5.5.